**Spotting a failed or unchecked bucket without an event**

A bucket can fail Anthropic's daily check, or go without a check result, and no `external_storage.failed` event may reach you. Listing your buckets reveals both cases for those the check covers. A last check older than 2 days, shown in `status.last_checked_at`, should be reported to your Anthropic account team. A `false` in `status.healthy` calls for the same response as a storage event: notify the account team, repair the bucket, and get it again about a day after the last check. This is the storage catch-up for organization webhooks, in beta on the Claude API.